A property-inspection startup turns field notes and photos of roofs and basements into written reports. Its pipeline chops long inspection histories into small pieces and has staff type captions for every photo, on the assumption that the model reads only short text.

Claude Opus 5.5 (`claude-opus-5-5`) makes both workarounds worth revisiting. It accepts text and images as input, so photos can be sent alongside the notes. Its context window is 1M tokens, roughly 555k words, which leaves room for long histories without heavy chopping.

Two limits shape the design. Output is text only, so the model writes the report but does not return pictures. The max output is 128K tokens on the synchronous Messages API, so each report generated that way has to fit within that length. Opus 5.5 is a legacy model; Claude Opus 5.6 is the current Opus.